**The draft-design-system skill**

**draft-design-system** is a skill in Claude Desktop on third-party (3P) that has Claude write a design system, the folder of brand files used for designs and slide decks (version 5.11492.0 or later). First, the brand's logos, fonts, guidelines, and any decks or code that show the brand well go into one folder. The user then starts a conversation from the home screen, adds that folder with **Project or folder**, types `/`, chooses **draft-design-system**, and describes the goal. Claude writes the result as a new folder and reports what it assumed and what is missing.